Claude Code cloud scheduled tasks (formerly routines, in research preview) run autonomously, and each run is a full Claude Code cloud session. During that session Claude runs shell commands, uses skills, and calls any connectors you included in the task. The available skills include the ones committed to the repository that was cloned for the run. Creating a task involves no choice of permission mode.